A nursing student named Tomás asked Claude on claude.ai how blood flows through the heart. A classmate had received a diagram for a similar question, but Tomás got only paragraphs, and he spent ten minutes hunting for a switch he assumed he had missed.

Nothing special has to be set up. Claude decides when a visual would help and then draws it inside its answer. When an expected visual does not appear, a plain request brings one in. Any version of these phrases works:

- "draw this"
- "show me"
- "can I see that"
- "visualize this"

Tomás can reply "show me" in the same conversation, or put the request into his opening question next time. He should also check his device: Claude's inline visuals are available on the web and in the desktop apps, on all plans during the beta, and not on mobile yet.